An alert fires on a dashboard for a newsroom's headline suggestion tool. The developer wrote it to complain whenever an encrypted object in the Google Cloud Storage bucket still exists in any form on day 28, and it now complains constantly.

His threshold is too tight. The bucket is customer-owned storage for Enterprise Frontier Safeguards (EFS), which is in beta, and the objects are Sealed Safety Data: prompts, responses, and model reasoning, encrypted in Anthropic's format.

In a Google Cloud Storage bucket, cleanup happens in two steps, and the bucket's own lifecycle rules perform both. They delete each object of Sealed Safety Data after it's 28 days old. They then permanently remove it at least a day later. Because the gap is a minimum of one day, not exactly one day, the alert should allow time beyond day 29 before treating a leftover object as a problem.